To raise the likelihood that an email is opened, its preview text should bring context or intrigue in 40-90 characters and complement, not repeat, the subject line. The subject line itself comes in 2-3 versions, under 50 characters where possible, with mobile preview behavior noted. Those versions take different angles, such as a question, a benefit, urgency, curiosity or personalization. These guidelines belong to the email-sequence skill of the Marketing plugin, which Anthropic keeps in its knowledge-work-plugins repository.